For AD FS, the `resource` attribute of `inferenceIdpOidc` in Claude Desktop on third-party (3P) (since version 2.7032.0) names the access-token audience and must be one of the relying-party trust's identifiers. The app sends a value with no scheme as `https://<value>`, so a plain name or a GUID does not match. Add an `https://…` or `urn:…` identifier to the trust and enter that. The attribute is used only with `bearerTokenType` set to `access_token`.